A 400 error partway through a conversation can trace back to the application rewriting its own history. Perhaps it altered an old message, replaced earlier turns with a summary, or rebuilt its tools or system prompt before calling the Claude API again. Each such change makes all thinking blocks after it invalid, thinking blocks being the response content that holds Claude's thinking. The models subject to this rule are Claude models with preserved thinking.